Someone who wants Claude to produce diagrams, or better code, from Figma context can add the Figma plugin from the Claude Marketplace. A different need, such as searching for a design, creating one, autofilling it or exporting it, is met by the marketplace's Canva plugin, which acts on Canva designs. Plugins like these two connect a team's apps, data and tools to Claude.